A cross-platform controller in the Zoom Windows Meeting SDK can still have Windows-only helpers, and the video branch of the SDK's singleton tree shows this. Two of its three Level 3 leaf helpers, `ICameraController` and `ISetVideoOrderHelper`, are tagged `[LEAF - Windows]` in the Zoom plugin's singleton hierarchy guide (Anthropic's knowledge-work-plugins repository), while the third, `IMeetingCameraHelper`, is tagged simply `[LEAF]`. Their shared parent, listed among the controllers for all platforms, is `IMeetingVideoController`.